A transit agency's trip-help service picks its model from a config file, and an engineer wants a startup warning whenever the chosen model is sensitive to edited conversation history. The relevant feature is the prefix check on thinking blocks, which fails when `system`, `tools`, or an earlier message changed after Claude produced a block. Its status is stable, and nine model IDs are supported:

```
claude-fable-5-2
claude-fable-5-1
claude-mythos-5-2
claude-mythos-5-1
claude-opus-5-6
claude-opus-5-5
claude-sonnet-5-6
claude-sonnet-5-5
claude-haiku-5-5
```

These are the models with preserved thinking. When the config names one of them, the service should be append-only: unchanged assistant turns, one fixed copy of `system` and `tools`, and updates added at the end. If it names none, nothing needs changing for the check.